More reps, meaning repeated runs of each case, or more cases will shrink the chance variation in an eval's score, known as its noise floor. That offer belongs in the round's status message when hill-climbing a Claude-powered app reaches a point where even the costliest failure behavior loses less than the floor. Padding out the proposed change does not help there, and sorting the failures into categories is the next step. The loop treats this condition as a stall.